A comic-book shop's pull-list recommender broke in February 2026, and its developer patched it by stepping up to the next Claude Sonnet model name he remembered. It broke again in June and once more at the end of November.

Each failure matched a retirement on Anthropic-operated platforms, including the Claude API:

| Model | Deprecated | Retired |
| :-- | :-- | :-- |
| `claude-3-7-sonnet-20250219` | October 28, 2025 | February 19, 2026 |
| `claude-sonnet-4-20250514` | April 14, 2026 | June 15, 2026 |
| `claude-sonnet-4-5-20250929` | September 30, 2026 | November 30, 2026 |

Requests to a retired model fail, so none of the three names works there any longer. The recommended replacement for `claude-sonnet-4-5-20250929` is `claude-sonnet-5-6`. Partner-operated platforms run on separate schedules: Claude Sonnet 4.5 is listed as available in deprecated form on Amazon Bedrock (`bedrock-runtime`).